**An optional header that a tunnel lookup still needs**

When fetching an MCP tunnel from the Claude API, one header is marked optional yet cannot be left out: `anthropic-beta`, typed as an array of AnthropicBeta, has to include `mcp-tunnels-2026-06-22` because the research-preview Tunnels API requires it. Two string headers, `anthropic-version` and `anthropic-workspace-id`, are also marked optional. These three make up the header list of Get Tunnel, `GET /v1/tunnels/{tunnel_id}`, which can change with no deprecation period.

```bash
-H 'anthropic-version: 2026-10-21' \
-H 'anthropic-beta: mcp-tunnels-2026-06-22'
```